Splitting Claude API traffic into workspaces and checking which end customers are eligible both follow the acceptance of terms covering those customers' traffic. The work falls to organizations that offer zero data retention in promptable offerings on certain models to end customers, the people using Claude through their product or platform. There is no need to wait until profile creation and ID checks are complete before beginning. Together, these tasks form the ZDR step of user profile setup.